A florist's ordering chat takes simple bouquets on Claude Haiku 5.5 and passes large event orders to Claude Opus 5.5. At the handover, a cleanup function wipes the first model's reasoning, on the theory that the second model would choke on it or that it would be billed.

The function should go. On the Claude API, thinking blocks from another model belong in the history as they are. The API drops whichever ones the new model can't read and charges nothing for them. Stripping them in the client also loses a fallback credit.

The developer had considered a second workaround: padding turns that contain no reasoning so that the history looks uniform. That is unnecessary with adaptive thinking, where an assistant message without a thinking block is valid. This includes history from a model, or a setting, that didn't think.